**Finding the clauses that matter in a long agreement**

Picking the relevant portions out of a legal document, and grasping what a particular line item or important clause implies, is simpler when the summary is sorted under set headings. The Claude Cookbook's August 2024 summarization guide shows this on a sublease: with `claude-sonnet-5-5` set as the model, the commencement date landed under Important Dates/Deadlines and the rent schedule under Key Terms and Conditions. The headings came from a framework written explicitly into the prompt, a technique known as guided summarization.